**Finding chats from the unified Claude experience**

Where can a Claude Enterprise organization retrieve conversations that took place in the unified Claude experience? As of October 8, 2026, those chats were included, in beta, alongside the chats already being returned, and the existing Compliance Access Key was enough to reach them. The place to look is the set of chat endpoints in the Compliance API.